**Uninstalling a retired plugin from users' machines in Claude Code**

Suppose a marketplace maintainer retires a Claude Code plugin and wants it gone from the machines of people who installed it, not only from the catalog. Deleting its entry from the `plugins` array in `marketplace.json` triggers that uninstall, with exceptions, when one top-level boolean is turned on. That field is `forceRemoveDeletedPlugins`, and the value to give it is `true`:

```json
"name": "acme-tools",
"forceRemoveDeletedPlugins": true
```